An export of company data from Claude finished on Tuesday, and the office manager at an architecture studio wants to know whether anybody actually fetched the file afterwards. Knowing that it was generated is not enough for her; she is after the download itself.

The record she needs is the `org_data_export_accessed` activity in the Compliance API activity feed. It is logged when an organization data export file is accessed or downloaded via a signed URL. That makes it distinct from `org_data_export_completed`, which only says the export was completed. The studio's developer can retrieve these entries with:

```
GET /v1/compliance/activities?activity_types[]=org_data_export_accessed
```

Each entry includes an `actor` and may include `created_at`, along with `organization_id` and `organization_uuid` to show which organization the activity belongs to.